# Decision guide: should a paid latency lever be tried?

A lever is a change that can shorten the wait in a Claude API application. Some levers raise the bill, and the `/claude-api latency-optimize` workflow handles them with the questions below.

**Is the lever one that costs money?** The paid group includes fast mode, pre-warming, a longer cache duration, keep-alives, hedged requests, concurrent subagents, a larger model and a higher effort level.

**Are its facts current?** Fetch the lever's live documentation before stating whether it is available, which parameters it takes, what limits apply or what it costs. Fetch current pricing before quoting any dollar figure. If no figures can be obtained, give none, and rank the change as largest, medium or small.

**What does it add?** Put two numbers next to each other: the cost of one task today and the amount the lever would add. That comparison shows whether the lever fits within the cost limit.

**Which limit applies?** If the user has set one, there is nothing further to ask: report whether the lever fits, along with its price. If the user never answered the cost question, the limit is no extra cost per task. The limit covers the total per task rather than each change, so a paid lever can be tried alongside savings, such as a smaller model or fewer output tokens, that could return the total to today's level.

**What if it does not fit?** Keep it in the report. The lever is described with its price and marked "above your cost limit". When the limit is merely the default rather than the user's own choice, the label says that too.